**Q: I saw the name Vibecode on Anthropic's site. What is it, and what does it have to do with Claude?**

Vibecode is a platform that teaches people how to design, build, and publish production-ready apps entirely from their phone. A user holds a natural conversation with Claude, Anthropic's AI model, and gets from design to publication without writing a single line of code. Anthropic published a Claude Platform customer case study about the company under the title "Vibecode accelerates mobile app development with Claude." That case study covers why Vibecode picked Claude, how Claude powers app creation inside the product, and the results the company saw.